**How Claude discovers an MCP server's tools**

On connecting to an MCP server, which is a program offering tools that Claude can call, Claude asks the server which tools are available. You can reproduce that discovery step from a terminal to see what Claude will be told. With a local Streamable HTTP server listening on port 3000, POST this JSON-RPC message to `/mcp`:

```bash
curl -sS -X POST http://localhost:3000/mcp -H 'Content-Type: application/json' -H 'Accept: application/json, text/event-stream' -d '{"jsonrpc":"2.0","id":2,"method":"tools/list","params":{}}'
```

The `method` field names the request responsible for discovery: `tools/list`.